Delete, for a local Code session in Claude Desktop, changed in v18.19841.1 (2026-12-01). After a session was deleted, its conversation might no longer be resumable in a terminal. That included a conversation the user had continued in the terminal, and one opened in the app by resuming or importing it. Delete could also offer to remove the session's closed side chats.